**Finding a Zoom Video SDK Windows sample for cameras and sharing**

Testing a camera and microphone before joining a session is demonstrated by VSDK_PreviewCameraAndMicrophone. Several video streams from multiple cameras are the subject of VSDK_MultiStreamVideo. A second camera can be handled in two ways: as multi-camera sharing in VSDK_Share2ndCameraAsMultiCam, or with its content sent as a share in VSDK_Share2ndCameraAsShareScreenDemo. Custom preprocessing of shared content appears in VSDK_ShareScreenPreprocessorDemo. The Zoom plugin in Anthropic's knowledge-work-plugins repository catalogs each of these official Zoom samples.